**Q: Am I right that an out-of-date IPS gets flagged by the portfolio-rebalance-review skill but doesn't stop the rebalance?**

Yes. In Anthropic's Claude for Financial Advisors plugin, that skill has Claude compare the "last reviewed" date on the IPS (investment policy statement) with the firm's stated review cadence. Any staleness is noted alongside the drift table, and the rebalance is not blocked on it. When the firm has no cadence on file, the default is to flag anything not reviewed in the last 12 months, a period the skill calls "a common industry norm for fiduciary accounts". Claude also asks the advisor for the firm's actual policy in that case.